**Do I need a separate batch of eval runs to diagnose my Claude app before comparing models and effort levels?**

No separate batch is needed. An eval-driven cost-reduction search for a Claude app starts with repeat runs of the unchanged configuration, which set the noise bar: the number that says how big a score or cost delta must be to be believed. Those same runs also feed the round-0 diagnostic for the model×effort walk, the step where you compare combinations of Claude model and effort level.

While you are measuring the bar, open the transcripts of those baseline repeats and read out two things: output-token share and turns per task. One set of runs then gives you both the noise figure and the diagnostic inputs.